**Returning a repaired conversation to strict checking**

After a history change on `claude-opus-5-6` or another Claude API model with preserved thinking, old thinking blocks are invalid while newer ones remain usable. Deleting the old ones that get discarded on each request, and retaining the reasoning generated afterward, leaves a history that succeeds under `prefix_mismatch_behavior: "error"`, as long as no further change has crept in. The discarded blocks are listed in each response's `input_transformations` array. That cleanup is what lets the conversation's requests go without the beta setting `"drop_block"`.